**Q: We're moving our Claude app to a Microsoft Foundry deployment hosted on Azure. I assumed our `web_fetch_20260318` tool definition carries over unchanged. Does it?**

It does not. Foundry deployments hosted on Azure support a single web fetch version, the basic `web_fetch_20250910`. Three features of the newer versions are missing there: dynamic filtering (Claude writes and runs code to filter fetched content before it reaches the context window), response inclusion, and cache bypass. Change the `type` in your Messages API tool definition:

```json
{"type": "web_fetch_20250910", "name": "web_fetch"}
```

Basic fetching of webpages and PDF documents still works with all models on these deployments. The limit is specific to Azure hosting; Foundry deployments hosted on Anthropic support every web fetch version.